**Q: Running srt with the MXC backend, I wrote a file to `%TEMP%` in one command and the next command couldn't find it. My npm cache also seems to vanish. Why?**

Under the MXC backend of the Anthropic Sandbox Runtime (srt), `%TEMP%`, `%TMP%` and `%LOCALAPPDATA%` are per-command scratch. MXC points them at a folder of its own for each command and deletes that folder when the command ends. A file written there is not seen by the next command or on the host.

The same mechanism explains your cache: caches kept under `LOCALAPPDATA`, such as those of npm and pip, do not persist between commands. The host's own temp folder is still writable, provided you address it by its full path.